The code `transcripts_storage_required` asks for one more field. When a Claude Admin API request that attaches your Amazon S3 bucket to a workspace fails with it, set `inference_data_privacy.transcripts_storage` as well, within the same request. That field controls where Transcripts and Safety Cases go under Enterprise Frontier Safeguards, a beta feature. Another attach code, `storage_profile_mismatch`, states a matching rule: bucket and workspace need the same user profile, or neither may have one. For that code, follow the instructions in the error's `message`.